Reviewing a document through suggestions that can be approved, rejected, or commented on is one common use for a playground, an interactive explorer contained in a single HTML file. The Playground plugin in Anthropic's claude-plugins-official repository covers document review with this approve/reject/comment workflow through the template called document-critique.